**Is the Anthropic Rust SDK missing examples altogether?**

*Someone on a forum said Rust is "the exception" when it comes to SDK examples, so I figured there's no sample code for it at all.*

That reading is too broad. The `anthropic-sdk-rust` repository (`https://github.com/anthropics/anthropic-sdk-rust`) ships runnable programs under `examples/`, just as the other Anthropic SDK repositories do.

The exception concerns one group of samples: the refusal-fallback / `fallbacks` examples. The Python, TypeScript, Java, Go, Ruby, C# and PHP repositories include them, showing client-side middleware registration, fallback state and the server-side `fallbacks` parameter. The Rust repository is the only one that doesn't include that group. You have Rust example programs to run, but none of them is a refusal-fallback example.